**We already swap out credentials on our own schedule from a secrets manager. Having Claude keys also expire on a separate clock feels redundant. Is there a setting for teams like us?**

There is: choose **Never** as the expiration when you create the Developer API key in the Claude Console. That option is intended for your arrangement, where the key is kept in a secrets manager and you handle rotation yourself.

Two limits apply. First, an organization with a maximum expiration policy doesn't get **Never**; the Console removes it and caps presets and custom dates at the policy's maximum. Second, the choice has to be made at creation. An existing key with a 30-day lifetime can't be converted to **Never**, so you would create a new key and store that one instead.